Lena, the only backend engineer at a logistics startup, has sketched a plan for three custom systems: one to summarize long agent conversations, one to prune old API responses, and one to carry notes between sessions. She wonders how much of that orchestration she must design herself.

Anthropic's API offers first-party implementations of all three strategies, so teams can adopt them without building orchestration infrastructure:

- **Server-side compaction** distills the context window into a high-fidelity summary when a conversation gets long.
- **Context editing** includes tool-result clearing, which drops old, re-fetchable tool results and keeps the record of each call.
- **The memory tool** lets the agent write notes to persistent external storage that lasts across sessions.

Her remaining work is configuration and integration: serializing the compaction block back, testing clearing settings on her workload, and implementing a handler that stores the memory files.